**Should my refusal handler run when the compaction block is null?**

*We route every `stop_reason: "refusal"` on a Claude API message thread into the standard after-a-refusal procedure. One response also had a `compaction` block with `content: null`. Same handling?*

No, treat it separately. A `null` block under threshold compaction (beta, `compact_20260112`) tells you the request reached the token trigger and the API stopped there without producing a summary. A `"refusal"` alongside it means safeguards blocked the summary.

The API stored nothing from that request, so the usual after-a-refusal procedure for message threads doesn't apply. Recover the way you would for any missing summary. After a refusal, prefer writing your own summary (only if no async tool call is running) or sending the full conversation without `thread`.